`created_at.gte` is one of four `created_at` range parameters on the Compliance API remote session list, along with `gt`, `lt` and `lte`. Each takes a timestamp in RFC 3339 format and bounds the results by creation time. The endpoint, which lists sessions such as cloud Cowork and Claude Tag sessions, is available only to Claude Enterprise organizations. This cURL request lists sessions created since June 1, 2026:

```bash
curl -G "https://api.anthropic.com/v1/compliance/apps/sessions/remote" \
  -H "x-api-key: $ANTHROPIC_COMPLIANCE_ACCESS_KEY" \
  -H "anthropic-version: 2026-10-21" \
  --data-urlencode "created_at.gte=2026-06-01T00:00:00Z" \
  --data-urlencode "limit=100"
```